An account manager at a recruiting-software company asks the engineer, Dmitri, for an alphabetical roster of every client they have registered with Anthropic. The list Dmitri pulls arrives with the most recent clients on top.

Those records are user profiles in the Claude API, one for each registered end customer, and `GET /v1/user_profiles` lists them newest first by default. Two types describe the sorting. `UserProfileListOrderBy` is the sort field: `created_at`, which is the default, or `name`. `UserProfileListOrder` is the direction: `asc` or `desc`.

For the roster, Dmitri sorts by `name` in the `asc` direction. Sorting by `name` is case-insensitive, so a client entered in lowercase falls among the capitalized ones. Profiles without a name sort last, which is where the account manager should look for clients that were registered with no name.